Dmitri runs the proxy that his company's AI requests pass through. Developers there use Claude Code in more than one app, and he wants to tell from each request which app sent it.

Claude Code 2.1.346 added that information for requests that go through an LLM gateway like his. The requests now carry `cc_entrypoint`, the name of the Claude Code app in use, inside `metadata.user_id`. Dmitri can read it from that field at the gateway.

A team that would rather not send the value can leave it out with an environment variable:

```bash
CLAUDE_CODE_ATTRIBUTION_HEADER=0
```

With that variable set to `0`, Claude Code leaves `cc_entrypoint` out of the requests it sends through the gateway.